Dispatchers at a courier firm wait on a Claude API agent that replans routes, and the ordinary run feels slow, not just the rare outlier. A timeout set above what healthy tasks need would rarely move the median. Two prompt changes on Claude Platform aim at the typical task as well as the tail: telling the model that time matters, and showing it the elapsed time. Anthropic publishes a recipe, a placement and a measured effect for them, but the figures belong to the placement that was measured. If the firm puts the clock somewhere else, those figures don't carry over, so the team has to time its own version. It should also run its eval, since pressure to finish can cost quality, and check how the target model treats injected harness text.